**Two addresses for Zoom Meetings integrations**

To check a Meetings endpoint against Zoom's own OpenAPI definition, use the JSON at https://developers.zoom.us/api-hub/meetings/methods/endpoints.json. To call the endpoints, use `https://api.zoom.us/v2` as the base URL. Both addresses come from `meetings.md`, the Zoom Meetings API reference shipped in the rest-api skill of the partner-built Zoom plugin in Anthropic's anthropics/knowledge-work-plugins repository, which treats the OpenAPI JSON as canonical.

```
Base URL:     https://api.zoom.us/v2
OpenAPI JSON: https://developers.zoom.us/api-hub/meetings/methods/endpoints.json
```